**Middleware or `extraHeaders` for `anthropic-workspace-id`?**

A middleware and the client's `extraHeaders` differ in how far they reach in the Claude API PHP SDK. A header set by middleware also gets to the tool runner and the Managed Agents methods. The client's `extraHeaders` do not survive there, because the tool runner and those methods send `extraHeaders` of their own, replacing the client's. For a client-wide `anthropic-workspace-id`, the middleware is the right choice. Given a closure `$workspaceMiddleware` that sets the header:

```php
$client = new Client(requestOptions: ['middleware' => [$workspaceMiddleware]]);
```